Building your own request object in Java, such as for a test of an interceptor, needs a base URL in the Claude Java SDK release that uses Claude API version `2026-10-21`. Start from `HttpRequest.builder()`, choose the method, and supply the URL through the builder's `baseUrl` method before calling `build()`.

```java
// Before
HttpRequest request = HttpRequest.builder()
    .method(HttpMethod.GET)
    .build();

// After
HttpRequest request = HttpRequest.builder()
    .method(HttpMethod.GET)
    .baseUrl("https://api.anthropic.com")
    .build();
```